**Sending every eval case to every model in one call**

To compare several Claude models on the same eval, build one request per pairing of model and case. A Python list comprehension over `MODELS` (model names) and `CASES` (test cases with `id` and `prompt` keys) does this, giving each request a unique `custom_id` label plus a `params` object with the request settings.

```python
batch = client.messages.batches.create(
    requests=[
        {
            "custom_id": f"{case['id']}_{model}",
            "params": {
                "model": model,
                "max_tokens": 1024,
                "messages": [{"role": "user", "content": case["prompt"]}],
            },
        }
        for model in MODELS
        for case in CASES
    ]
)
```

The method that accepts this list as one Batch API batch is `client.messages.batches.create`.